From a shell, the newest version of a Plugin in a Claude Enterprise organization can be fetched with a single curl command that sends the key as a bearer token in the `Authorization` header and sets `anthropic-version` to `2026-10-21`.

```bash
curl https://api.anthropic.com/v1/organizations/plugins/$PLUGIN_ID/versions/latest \
    -H 'anthropic-version: 2026-10-21' \
    -H "Authorization: Bearer $ANTHROPIC_API_KEY"
```

Replacing `latest` with a `pluginver_` ID fetches that specific version. The command calls the Plugins API's Get Plugin Version endpoint.